**I put a new name in `tags` thinking the Claude Admin API would accept any label, and got `unknown_tag_key`. What went wrong?**

The names in `tags` must be tag keys that your organization already has, and tag keys are defined in claude.ai's settings. In the project tags beta (beta header `ce-project-tags-2026-10-09`), the `400` error code `unknown_tag_key` means that one of the names you sent isn't among them.

To fix it, list your organization's tag keys through the Admin API and make each name in `tags` match a `key` exactly. The error doesn't say which name failed, so compare every name in the request against the list.